Three days into a ticket from a gym chain, the developer of a workout-plan generator has ruled out every cause they can check. The chain shows as **Linked**, the request authenticates with an accepted credential, and the chain pays Anthropic directly with billing set up. The Claude API still answers 403 `user_profile_not_billable`.

In linked billing, the Claude Platform OAuth beta feature that bills a customer's organization for an app's requests, the last cause of this error is something only Anthropic can see. The developer sends a refused request's ID to Anthropic support, or to their Anthropic account team if they have one.

The ID is in the `request-id` response header on `/v1/messages` and in `x-request-id` on `/v1/chat/completions`. Logging it, along with the whole `error.message`, for each refused request makes the escalation quick.